**Worked example: a campaign tracker in Claude Sheets**

Priya's company is on a Team plan, one of the plans (with Pro, Max, Ultra, and Enterprise) where Claude Sheets, the spreadsheet built into Claude, is offered in beta. She types in a chat, "Build a campaign tracker with owners, dates, and status." She could also have picked the "Sheets" tile in the Artifacts tab (in the new look, "Library" then "New") and described the sheet or started blank.

**Owners.** Priya types @ in a cell and selects a colleague from her organization, a feature of Team and Enterprise plans. One campaign has two owners, so she clicks the cell and adds another person.

**Cell types.** A right-click on a cell, then "Insert," offers "Dropdown," "Checkbox," and "Date." She adds a status dropdown and launch dates. Double-clicking a date opens a date picker, except where a formula calculates that date.

**Layout.** Claude Sheets recognizes the block with its header row as a table, styles it as one, and keeps the header visible during scrolling. Priya right-clicks column letter A to freeze it; the same menu groups, moves, or resizes rows and columns. She sets spend to currency with "Number format" in the toolbar and joins the title cells with "Merge cells."

**Color and charts.** Under "Conditional formatting," found in the toolbar or right-click menu, she types "red if over budget" and selects "Write rules." She then selects the spend figures, chooses "Insert chart," and picks a type. Right-clicking and selecting "Make chart" would also work, as would describing the chart and selecting "Make this chart."